Claude Whiteboards, the shared brainstorming board that Anthropic released in beta on November 10, 2026, can be used to give structure to a disorganized plan. A user talks through the messy plan out loud, and Claude can then lay it out as a timeline. According to Anthropic's changelog, that timeline includes owners and dates.